**Garner Health's standardized development lifecycle in Claude Code**

Garner Health, a healthcare technology company, built one software development lifecycle (SDLC) for its whole engineering organization. Anthropic's article "Running auto mode in production," dated August 7, 2026, reports that this lifecycle runs in Claude Code as a plugin of standardized skills. It depends on auto mode, the Claude Code setting in which a classifier evaluates each action an agent wants to take and blocks those that look potentially harmful, instead of asking a person to approve every command.

The lifecycle follows a set order. An agent first picks up a task and explores whatever context it has access to. It commits context files to the repository. Next comes a stage that Evan Magnussen, Garner's platform engineering manager, calls "antagonistic research": the agent pressure-tests its own assumptions before it starts to build. Implementation follows that stage. Throughout the sequence, the agent stops for a human only when it needs context that it cannot find by itself.

Magnussen ties the design directly to auto mode. In his account, the research-heavy stages were not possible before auto mode existed. He describes permission management in that earlier period as a tedious cycle of hand-curating lists of approved commands and watching piped commands get rejected. Of the lifecycle as a whole he said: "We've built out a standardized software development lifecycle for the entire engineering organization that is really only possible because of auto mode."